The rep counter that a climbing coach keeps on her home screen adds one at a time, and she wants it to add five. She considered asking for a new one from scratch, but a custom widget in Claude for Android (beta, on Pro, Max, and Ultra plans) can be edited after it's made.

One route is to return to the chat where she made it and ask Claude for the change or fix. The other is the widget's page, which has a "Tell Claude what to change" box. She opens that page by tapping the widget anywhere outside its buttons, or by tapping the widget in Artifacts.

If the widget can't load, or a new version can't be installed, she may see an option labeled "Fix with Claude."